**Smaller results or a cold cache after adjusting a token allowance**

An agent on Claude Platform begins delivering cut-down versions of the work, or finishes sooner than the job warrants. In another run, the prompt cache is lost right after the code revises the loop's token allowance. Both effects trace to the task budget, the shared countdown visible to the model across all requests in a loop. An overly tight figure can cause the early stop or the scaled-down task, and any mid-task edit to the figure invalidates the cache.